A backend developer at a logistics company was told to "switch on the new safeguards program" for the team's route-planning assistant, and she isn't sure whether she can do it herself. The program is Enterprise Frontier Safeguards (EFS), a beta offering on Claude Platform that is set up in the Claude Console, and setup needs the Organization Admin role there.

Getting access is the first of five setup parts. An Organization Admin obtains it by accepting the EFS terms on behalf of the organization. If the developer doesn't hold that role, she has to bring in a colleague who does. One shortcut exists: when the company's Anthropic account team has already given the organization access, nobody needs to accept the terms, and the admin skips this step. Access alone doesn't turn EFS on for any workspace.